Until an admin picks something else, a custom role in a Claude Enterprise organization shows "Organization default" as its starting model. Giving the role its own model means editing or creating the role, going to its Models tab, and choosing among only those models the role can access, then confirming with "Save role." The field that holds this choice is Default model, and its value takes precedence over the organization default for that role's members.